When Zoom's meetings report spans more than one page, a script has to keep requesting pages until none remain. A `do...while` loop fits the job because the first request must run before any token exists, so the token variable begins as `null`. After every response, the meetings are added to the running list and the token for the next page is read.

```javascript
meetings.push(...response.data.meetings);
nextPageToken = response.data.next_page_token;
```

The condition `while (nextPageToken)` stops the loop when no token comes back. This pagination pattern sits inside `exportMeetingsToCSV` in the Usage Reporting & Analytics guide of the Zoom plugin for Claude.